A decision tree is the structure a developer creates when adding an intent classifier to an existing Claude support chatbot. Customer queries are routed through the classifier first and then on to specialized conversations. Every specialized conversation has its own set of tools and system prompts. The approach targets chatbots that handle incredibly varied tasks, and it requires an additional call to Claude that can increase latency.